# Runbook: reading probe behavior of self-hosted Claude Managed Agents on Kubernetes

A readiness probe reports whether a server is ready to serve. On a self-hosted Claude Managed Agents server, different probe symptoms point to different settings.

**Symptom: the probe answers `not_ready` but requests still succeed.** Check whether the server received a stop signal. For the length of `server.shutdown_delay` (`CMA_SERVER__SHUTDOWN_DELAY`), it continues serving while readiness says `not_ready`. The delay is `0s` unless you raise it, and it can't exceed `5m`.

**Symptom: the probe answers `503`.** The inference provider, which handles the server's model calls, may be rejecting the server's credential. Readiness returns `503` during such a rejection as long as `health.upstream_affects_readiness` (`CMA_HEALTH__UPSTREAM_AFFECTS_READINESS`) is `true`, which is its default. The credential is tested once per `health.check_interval` (`CMA_HEALTH__CHECK_INTERVAL`): `60s` by default and never less than `5s`.

**Symptom: probes hang and the pod restarts.** Look at `server.max_connections` (`CMA_SERVER__MAX_CONNECTIONS`). It caps the simultaneous connections on `server.addr` (`CMA_SERVER__ADDR`), the listening address, whose default is `127.0.0.1:8400`. Health probes count toward the cap along with event streams and worker polls. Once the cap is reached, a newcomer waits for another connection to close or for its own client to give up, and the kubelet restarts a pod whose probes wait too long. The default, `0`, sets no cap.

On Kubernetes these settings live in the `server.config` value of the server Helm chart. This example content removes the cap, adds a delay, and checks the credential more often:

```yaml
server:
  shutdown_delay: 30s
  max_connections: 0
health:
  check_interval: 20s
```